**Our Idira SWA identities end with the pod name. I was going to set the Claude rule's prefix to `.../sa/my-service-account*`. Is that OK?**

A wildcard is right, but yours drops a slash that matters. When a SPIFFE ID from Idira Secure Workload Access (SWA) ends in a pod or container name, swap only that final part for `*` in the Workload Identity Federation rule's `subject_prefix`:

```text
spiffe://prod.example.com/k8s-nodegroup/ns/my-namespace/sa/my-service-account/*
```

A `subject_prefix` ending in `*` grants access to every workload whose SPIFFE ID begins with the prefix. Without the `/` ahead of the `*`, the rule would also admit `my-service-account-2` to the Claude API.